Submitting the form at https://claude.com/form/workload-authorization-grants is the step that lets you test an authorization server with agent-identity JWTs from Anthropic. Expect two retention terms once you're in: session transcripts stay until you delete them, and zero data retention (ZDR) is unavailable unless the agents are self-hosted Managed Agents under Legacy ZDR. These terms apply to workload authorization grants in Claude Managed Agents, a Claude API beta under the header `managed-agents-2026-04-01`.